During a workshop on building agents, an instructor demonstrates a file-writing tool whose long argument shows up piece by piece with little wait. An attendee asks a general question: would that trick be off limits to a workload that has to run under zero data retention?

It would not be. The demo uses fine-grained tool streaming on Claude Platform, which streams a tool's input as Claude generates it and skips server-side buffering and JSON validation. The feature is eligible for zero data retention (ZDR), so a workload that requires ZDR can use it on `/v1/messages`. One condition belongs in the answer: restrictions apply when the request uses one of the Covered Models, so the chosen model has to be checked against that group.

Enabling it means setting `eager_input_streaming` to `true` on each user-defined tool and streaming the request. The accumulated input may be partial or invalid JSON.